"How's the funnel" and "where should I put my money next month" are growth questions, as are questions about lead origins, a stalled pipeline, a campaign's payoff, product movement, or sales and marketing performance in general. A question about only a single channel counts too. In Anthropic's Small Business plugin, finance questions go to the business-pulse skill, and these growth questions go to its twin on the growth side, growth-pulse.